**Can I use the customer's email address as the key that groups their Claude calls in traces? It would make searching easy.**

Choose a different key. The Anthropic SDK's grouping option is `conversation_id`: give several calls the same value and they are linked into one conversation in your OpenTelemetry traces, with the value written to `gen_ai.conversation.id`. That ID gets exported whether the content mode is `content` or `metadata_only`, so the mode that omits prompts and responses doesn't hide it. Personal data and secrets therefore don't belong in it. Use a neutral identifier, as in this Python example:

```python
chat = client.with_options(
    open_telemetry={**client.open_telemetry, "conversation_id": "conv_42"}
)
```

Calls made through `chat` share that ID. No conversation ID is set by default.